**"Also write the tests": handling a follow-up that enlarges the job**

After an agent on Claude Opus 5.6 has begun a bug fix, the user adds a request for a test suite. The token allowance chosen at the start does not have to stay. A different figure can ride on the very next Messages API call, at the price of no longer matching prompt cache entries created with the old figure, since the allowance forms part of the rendered prompt. The beta setting is `task_budget` inside top-level `output_config` (Java, PHP: `taskBudget`, `outputConfig`; C#, Go: `TaskBudget`, `OutputConfig`), with header `task-budgets-2026-03-13`.